Typed wrapper functions, identity management and integration code that is ready for a codebase are the output of the last step in an analytics instrumentation workflow from the Claude plugin marketplace. That step is `/product-tracking-implement-tracking` in the Product Tracking Skills plugin. Just before it, SDK-specific patterns are provided by `/product-tracking-generate-implementation-guide`.